Smartwatch screens are tiny, so a calendar app condenses each meeting invite into a few words and limits the response with `max_tokens` set to 30. That worked on Claude Haiku 4.5. On Claude Haiku 5.5 the request is accepted, but some notifications arrive blank, and the logs show a `thinking` block with no text after it.

A likely suspect is the small limit. Existing `max_tokens` values stay valid on Claude Haiku 5.5, which is why no error appears. However, adaptive thinking is on by default and thinking tokens count toward `max_tokens`, so a tight limit can be reached after the thinking and before any text.

The developer should revisit `max_tokens` and leave room for thinking as well as the answer. Claude Haiku 5.5 allows up to 128k output tokens.